The cost report is an endpoint of the Claude apps gateway admin API, added in Claude Code 2.1.317 (November 3, 2026):

```
GET /v1/organizations/analytics/cost
```

It reads past spend over a date range, either in total, per developer, per day, or per identity provider (IdP) group. For grouping by IdP group, the same release added a daily record of each developer's IdP groups. That record exists on gateways with `admin:` set and is kept for `admin.identity_retention_days`.